`inferenceAnthropicGoogleCloudProjectId` and `inferenceAnthropicGoogleCloudWorkspaceId` are managed-configuration keys in the Connection category of Claude Desktop on 3P (third-party). The app shows the first as "Google Cloud project ID" and the second as "Claude workspace ID". They are separate keys from the `inferenceVertex*` family, which includes `inferenceVertexProjectId` ("GCP project ID"). Both `inferenceAnthropicGoogleCloud` keys also work with the Admin Console.